Anthropic's case study on Presien names the end-to-end agentic workflow as the capability representing the biggest leap. A safety manager issues a single instruction for a complex, multi-step task, and Claude, whose version the study does not state, executes the full sequence. These workflows can be saved as a repeatable agent that runs continuously, recognizes a repeat scenario and deploys the workflow.